Kwame's console program for a radio station starts up, asks to enter a video call, and then sits silent. None of his event handlers print anything.

According to the Zoom plugin's Windows example for the Zoom Video SDK, in Anthropic's knowledge-work-plugins repository, a Windows message loop is critical: "Without this, callbacks will NEVER fire!" The loop pulls pending Windows messages and dispatches them. The example runs it in `main()` after joining:

```cpp
MSG msg;
while (!g_exit) {
    while (PeekMessage(&msg, NULL, 0, 0, PM_REMOVE)) {
        if (msg.message == WM_QUIT) {
            g_exit = true;
            break;
        }
        TranslateMessage(&msg);
        DispatchMessage(&msg);
    }
    std::this_thread::sleep_for(std::chrono::milliseconds(10));
}
```

The inner loop processes all pending messages with `TranslateMessage` and `DispatchMessage`. A `WM_QUIT` message sets the `g_exit` flag and ends the loop. Each outer pass sleeps 10 milliseconds to avoid busy-waiting.